**Confirmation at 2:00, test at 2:10**

A customer reports at 2:00 that their bucket setup for Enterprise Frontier Safeguards (EFS) on Claude Platform has run. On Amazon S3, whose setup files you can read beforehand to review the file, the steps move straight to **Test setup** in the Claude Console or to Admin API activation, done as for your own bucket. The 2:10 start belongs to the cloud whose grants get 10 minutes to take effect, Google Cloud Storage.